**"Claude Code: Focus last message" (VS Code)**

"Claude Code: Focus last message" is a command added to Claude Code's VS Code extension in version 2.1.268. It moves keyboard focus to the newest message in the conversation and is meant for keyboard and screen reader users. The same release added another feature for those users: the Left and Right arrow keys change where an always-allow permission rule is saved.